**If I set `tool_choice` to `none`, the tool overhead drops to zero, right?**

Only when the request provides no `tools` at all. In that case a tool choice of `none` adds 0 system prompt tokens. With at least one tool provided, the Claude API automatically includes a system prompt that enables tool use, and `none` costs the same as `auto`.

The prompt's size depends on the model and on `tool_choice`. The values `auto` and `none` share one count, while `any` and `tool` share another. For every model with both counts listed, the `any`/`tool` count is larger. Claude Opus 4.8, for example, uses 290 tokens for `auto` or `none` and 410 for `any` or `tool`. Tool names, descriptions and schemas are counted in addition.